**The `type` field in an MCP server entry**

The `type` field in an MCP (Model Context Protocol) server's JSON entry tells Claude Code which transport to use. When `type` is missing, Claude Code treats the entry as a stdio server, meaning a local process. An entry with a `url` and no `type` therefore fails. Set `"type": "http"`, `"type": "sse"`, or `"type": "ws"` to match the endpoint before adding it:

```bash
claude mcp add-json example '{"type":"http","url":"https://mcp.example.com/mcp"}'
```

Check for the field whenever you copy an `mcpServers` block written for another MCP client.